Count the clients, pick a name, decide about the old install, then deploy. In a Claude Enterprise MCP tunnel certificate option change, you first make sure that pods and hosts on all installs total no more than three. Next you select another install name and work in a new directory. After that you determine whether the running install needs to come off early, and finally you set up the new one. Together these four steps make up the phase called "Add the second install."